Returning a "user declined" result from a tool's run function, in place of doing the work, blocks an unapproved action in every Claude SDK. This is how to gate tool calls if you keep using the beta tool runner, the helper that drives the tool-calling loop automatically. The preferred route for human-in-the-loop approval, however, is a hand-written manual loop.